**Design note: taking a Managed Agents Outcome from notebook to production**

*Context.* A Python prototype uses Outcomes in the Claude Managed Agents beta (`managed-agents-2026-04-01`): a writer agent drafts a cited brief, and a separate grader agent checks it against a rubric until it passes or the `max_iterations` cap is reached.

*Where the rubric lives.* The prototype passes `{"type": "text", "content": ...}` as the `rubric` of the `user.define_outcome` event, which is adequate for a notebook. Production uploads the rubric a single time with the Files API and passes `{"type": "file", "file_id": ...}`. One file then serves many sessions and can be reviewed like code.

*Whether to keep the grader.* Copying the criteria into the writer's system prompt is possible and improves its aim, but it does not replace the Outcome. A writer that knows the criteria still marks its own work: it declares a pass when it believes it earned one, leaves already-cited URLs unfetched, and misses small differences between a remembered quote and the page.

*What the call returns.* `client.beta.sessions.events.send` responds with `BetaManagedAgentsSendSessionEvents`. Inside `data` is a `BetaManagedAgentsUserDefineOutcomeEvent` with these fields to record per run:

- `id`, the event identifier, prefixed `sevt_`
- `outcome_id`, prefixed `outc_`
- `description`, `rubric` and `max_iterations`
- `processed_at`

*What to watch.* Track runs that end at the iteration cap. If all of them do, and the grader's finding is of the same kind on each pass, the feedback is not something the writer can act on, and the extra iterations cost money without converging.